An equity analyst is pulling figures out of a company's 10-K filing. The PDF is long, and any number that goes into his model needs a page reference that a colleague can check. A bare figure in a chat reply does not meet that bar.

The CiteLLM connector, which can be added to Claude from the Claude marketplace, is built for this case. Its listing says that when someone asks Claude about a PDF, every answer is accompanied by a precise citation. That citation identifies the page and the passage the answer was drawn from, and the passage appears highlighted in an interactive viewer.

CiteLLM names three sample uses: figures from a 10-K, a clause in a contract, and the key points of a report. The analyst's question is the first kind, so he asks Claude about the filing and reads each number beside its highlighted passage.